**Q: Our files carry Microsoft Purview labels. Can I see those through the Claude Compliance API, and why is the field sometimes null?**

The chat file metadata includes `purview_sensitivity_labels`, which gives the Microsoft Purview sensitivity labels that the file had when it was uploaded. Its value is one of Found, NotApplicable, Unreadable, NotChecked or null. Null means that no answer is available. One cause is that Anthropic had not enabled the field for the organization at the time the file was uploaded. For a project file, the field is always null. A null value does not show that the file was unlabeled, since only `found` with an empty `labels` means that. The field comes from `GET /v1/compliance/apps/chats/files/{claude_file_id}`.